Timeline is the third check in the fictional card-declines triage reference in Anthropic's oncall-kit repository. It compares the onset of the declines with two things: the `deploys` window, tracked in the #releases channel, and any changes to risk rules. The step carries a warning from the example's invented history. Risk-rule pushes were seen not to post to #releases, so the responder has to check the rules changelog explicitly.